**Tidying old messages undid the savings**

Marcus added a cleanup step to his meal-planning chatbot. Before every call to the Messages API, it fixes typos in the user's older messages and trims them slightly. Since then, `cache_read_input_tokens`, the count of tokens read from the prompt cache in each response's `usage` field, has fallen below the previous turn's value.

Prompt caching lets Claude skip rereading earlier text, but the API reads from the cache only when the earlier messages match exactly. An edited message no longer matches what was cached.

The fix is to resend earlier messages exactly as the app first sent them. Marcus keeps the original messages, appends Claude's reply and the user's new message, and leaves the older entries alone. With `cache_control` in every request, the read count should again grow each turn.